**I requested metadata with a version ID, so I figured the `id` in the response would just echo it back. It's a different value. Why?**

The two identifiers live in separate fields. When you call the Claude API compliance endpoint `GET /v1/compliance/apps/artifacts/{artifact_version_id}`, the `id` field holds the ID of the artifact, in a form like `claude_artifact_abc123`. The ID of the artifact version appears under `version_id`, in a form like `claude_artifact_version_abc123`. If you want the kind of value used in the request path, read `version_id`. Read `id` when you want to know which artifact the version belongs to.